**Sign Out User and OAuth tokens**

Sign Out User, a Claude API beta endpoint that signs an organization member out of Claude everywhere, also acts on OAuth tokens. It ends the tokens that were issued to that member for this organization.

```
POST /v1/organizations/users/{user_id}/sign_out
```

As a result, apps such as Claude Code must sign in again once the call has been made for the member named by `{user_id}`.